**Orchestrator workers**

"Orchestrator workers" is a Claude Cookbook recipe from December 2024 that describes an agent pattern with one central LLM (large language model) and several worker LLMs. The central LLM dynamically delegates tasks to the workers and then synthesizes their combined results. A related recipe, "Using Haiku as a sub-agent" (March 2024), divides financial report analysis between Claude models: Haiku sub-agents handle extraction and Opus handles synthesis.